Most lookups in a furniture retailer's product-data filler are simple and cheap, but a few run long and inflate the monthly Claude bill. This is routine work with a long cost tail, one of only two situations where the orchestrator strategy came out ahead in Anthropic's measurements. In that strategy a frontier model delegates bulk work to lower-cost worker models, built with multiagent orchestration in Claude Managed Agents.

Before adopting it, the developer should measure accuracy as well as cost. Anthropic's result comes from an easy slice of BrowseComp on earlier models, and it covers only problems that the delegated configuration answered correctly in every run. It therefore leaves open how delegation does on lookups the workers get wrong. The developer should pull real lookups from production logs, write an outcome check for each, and record score beside cost per task both with and without delegation.